# Troubleshooting: Claude has no tool for MCP events in Claude Code

**Symptom.** You ask Claude Code which MCP events it can subscribe to, and Claude has no tool for them. MCP events are a public beta feature that lets Claude start work when a connected Model Context Protocol server reports something, such as a completed build.

**Check 1: is the feature on?** Events need Claude Code v2.1.345 or later, started from your shell with a variable set. On macOS, Linux, and WSL, run `CLAUDE_CODE_EXPERIMENTAL_MCP_EVENTS=1 claude`. In Windows PowerShell, run `$env:CLAUDE_CODE_EXPERIMENTAL_MCP_EVENTS = "1"` followed by `claude`.

**Check 2: does your setup qualify?**

| Area | Requirement |
|---|---|
| Account | Signed in with claude.ai on a Pro, Max, or Ultra plan |
| Session | Local, interactive terminal, Code Mode off |
| Connection | No LLM gateway, feature-flag fetching on |
| Model | Supports auto mode |

Look at the permission mode as well. Claude can't subscribe in some modes, including `bypassPermissions` and `dontAsk`.

**Check 3: is the server eligible?** Only HTTP and stdio servers on MCP protocol revision 2026-07-28 work, and they must be servers you added to Claude Code, for instance through `.mcp.json` or `claude mcp add`. A claude.ai connector doesn't qualify yet.

**Check 4: everything passes and the tool is still missing.** Keep Code Mode off explicitly by setting `CLAUDE_CODE_EXPERIMENTAL_CODE_MODE` to `0`, then begin a new session:

```bash
CLAUDE_CODE_EXPERIMENTAL_MCP_EVENTS=1 CLAUDE_CODE_EXPERIMENTAL_CODE_MODE=0 claude
```

Once the tool appears, subscribe only to servers you trust, since an event can carry prompt-injection text and Claude can act on it with your permissions while you're away.